A contract developer has been hired by a small clinic network to connect its scheduling software to Zoom. She wants a trustworthy list of the health-related calls that Zoom offers, and she would rather not click through many documentation pages to assemble one.

The Zoom plugin, a partner-built Claude plugin in Anthropic's knowledge-work-plugins GitHub repository, contains such a list. Inside its rest-api skill sits the Zoom Healthcare API reference:

```
skills/rest-api/references/healthcare.md
```

The file calls itself the "Authoritative endpoint inventory for Healthcare" and says that it mirrors the official Zoom API Hub OpenAPI document for that product area. An endpoint inventory is a list of the methods and paths that an API accepts. Because this one follows Zoom's own OpenAPI document, she can open the file under `partner-built/zoom-plugin/` and read each method, endpoint, summary and operation ID from one table.